A developer at a documentation-tooling company added a beta header so that long tutorials could be continued after a cutoff, but left the request body untouched and wonders what else is needed.

Resumable Messages, the beta Claude API feature that returns a resumption token for a paused turn, is enabled by two pieces together: the `anthropic-beta` header `resumption-2026-10-08` and a `resumption` parameter whose type is `enabled`. The first request of a turn has no token. In the Python SDK, `betas` sets the header:

```python
import anthropic

client = anthropic.Anthropic()

with client.beta.messages.stream(
    model="claude-opus-5-6",
    max_tokens=32768,
    messages=[{"role": "user", "content": "Write a 20,000-word guide to Git."}],
    resumption={"type": "enabled"},
    betas=["resumption-2026-10-08"],
) as stream:
    response = stream.get_final_message()

print(response.stop_details)
```

The request is streamed, like other long requests, and `stop_details` is where a token appears if the turn pauses.